Showing the Zoom Video SDK preview in a WPF window means setting an Image control's `Source` on the UI thread, and only when a frame is present:

```csharp
if (e.Frame != null) {
    SelfVideoImage.Source = e.Frame;  // WPF Image control
}
```

A call arriving on another thread, where `Dispatcher.CheckAccess()` returns false, never reaches those lines: the handler queues itself through `Dispatcher.BeginInvoke` and exits. The Zoom plugin's Windows guide, in Anthropic's knowledge-work-plugins GitHub repository, places this logic in `MainWindow.xaml.cs` as the method `OnPreviewVideoReceived`.